A lawyer in a corporate legal department is updating the list of records that the yearly audit reviews. Staff run AI sessions on their desktops, and he wonders if those conversations belong on the list or are out of reach.

According to Anthropic, they can go on it, with a caveat. The company says that Cowork and Claude Code sessions on users' machines can now be part of an organization's audit process, "with some exceptions." What makes this possible is the Compliance API, which returns transcripts of those sessions. Anthropic announced the capability on August 11, 2026, in beta for Enterprise organizations.

So the lawyer adds local Cowork and Claude Code transcripts to the list with two notes: the feature is a beta limited to Enterprise organizations, and because of the exceptions he should not describe the coverage as complete.